**Q: I created a session in the Deal Desk app, but it just sits there idle. What makes the agent start working?**

Sending it a message does. In the Deal Desk Managed Agents workshop, the chat input POSTs to `app/api/steer/[id]/route.ts`, which is TODO 3. Your handler builds an event from the request body and appends it to the session with `client.beta.sessions.events.send()`. The route handles two event types: `user.message` for chat messages and `user.define_outcome` for declaring what a finished result looks like. The first `user.message` is what flips the session from idle to running, so a freshly created session stays idle until that event arrives.